Financial Analysis is a plugin listed in the Claude marketplace. Its listing describes it as a set of core financial modeling and analysis tools and names six of them: DCF, comps, LBO, 3-statement models, competitive analysis, and deck QC. DCF stands for discounted cash flow, comps is short for comparable company analysis, LBO stands for leveraged buyout, and deck QC means quality control of presentation decks. The plugin's page on claude.com carries an "Add to Claude" link.